**So `estimated_cache_write_usd` is exactly what I'll be billed for a model switch in Claude Code, right?**

Not exactly. The field, sent to PreModelSwitch hooks in Claude Code v2.1.251 and later, estimates in US dollars the cost of writing `context_tokens` (the tokens re-sent as the next prompt) into the new model's prompt cache at the rate for the `cache_ttl` lifetime. It leaves out the next response. It is also an estimate because the server may not have to re-cache the entire context.

Check the `pricing` field to see which rate produced the number. `"configured"` means your organization's own rates, when it has set them up. `"catalog"` means list price. `"default"` means an assumed rate, used when no price is known for the new model.